Streaming and tool-runner code holds three patterns that an upgrade of the `anthropic` Python SDK from 0.x to 1.x should examine. A type check meant for message streams appears as `isinstance(` against `Stream` or `AsyncStream`. A parse call given a stream argument appears as `messages.parse(stream=...)`, and a pydantic `.parse_obj` is not such a call. Compaction done on the client by the tool runner appears as `compaction_control`.